A denial under `auto`, the Claude Managed Agents (beta) permission policy, stays inside the subagent's thread when the denied call was a subagent's. The server cross-posts nothing to the primary thread, the session-level event stream. Both the event and the error tool result appear only on the subagent's own stream at `/v1/sessions/{session_id}/threads/{thread_id}/stream`. The subagent isn't stopped by the denial and keeps running.